After a clean load test, an engineering manager wants to tell leadership that the Claude apps gateway is proven for the full rollout. The test used `load_test_mode`, which requires Claude Code v2.1.282 or later and returns canned replies without calling a model provider. Her report needs to say what that result covers.

A test in this mode exercises the gateway, the Postgres database, and everything in front of the gateway. It says nothing about the provider's limits, speed, or network path. It also leaves out the wait at each replica's limit on concurrent upstream requests.

The logs still offer a clue about that last gap. A replica logs the `client requests are open` warning when more requests are open than its limit allows, which is the point where production requests start to wait. She should search the test logs for that warning before calling the run clean.